The Get Compliance Role endpoint of the Claude API is illustrated with a 200 response for a role whose `name` is "Organization Admin". That role's `description` reads "Full administrative access to organization settings and members". The two fields appear in the sample JSON for `GET /v1/compliance/organizations/{org_uuid}/roles/{role_id}` as follows, alongside `id`, `created_at` and `updated_at`:

```json
{
  "description": "Full administrative access to organization settings and members",
  "name": "Organization Admin"
}
```